**Cutting the direct route: one key set, one entry deleted**

Once each pod of a running Claude Enterprise MCP tunnel on Helm is confirmed to use the forward proxy, and not before, the pods' direct route to Anthropic can be removed from the chart's egress policy. If the proxy was added as a temporary MCP server entry, delete that entry alone, and give the Anthropic rule the proxy's IP ranges and port. In `values.yaml`, the deletion happens in `networkPolicy.egress.mcpServers` and the new values go in `networkPolicy.egress.anthropic`.